`using-appfollow` is an always-loaded skill in the AppFollow AI Toolkit plugin from the Claude marketplace. It sets the discipline for every other skill in the toolkit and is meant to be read before any AppFollow MCP (Model Context Protocol) tool is called. The rules that it enforces include a preview→approval→confirm ritual for writes and a shared vocabulary of MCP error codes.